A marketing agency keeps its brand style guide where all its copywriting agents can consult it. The collection keeps growing, and the developer cannot tell which jobs are adding to it, because she gave every job permission to write out of habit.

The fix is to narrow access. The guide sits in a Claude Managed Agents memory store, a beta feature for knowledge that persists across sessions. Sessions that merely read shared reference material have no need for `read_write` access, so the copywriting sessions can attach the store with `read_only`. Only sessions that actually add new memories, such as the job that updates the style guide, keep `read_write`.

With fewer writers, it is easier to track where the store's growth originates. That helps her stay under the 10,000-memory limit, at which writes to new memories fail.